A law firm's operations engineer is writing a tool that reads Claude's settings in the Slack workspace of a recently acquired practice. She can see the workspace in Slack, yet every request for its channels returns `404`.

In the Claude Tag API, a beta for Claude Enterprise organizations only, access follows ownership. An organization owner connects a Slack workspace to the organization in claude.ai, and for as long as that connection stays active, the organization owns the workspace and its channels. A channel or workspace owned by someone else returns exactly the `404` that a nonexistent one returns, so the status code can't tell her which case she has hit.

She should confirm that the IDs are correct, then ask an organization owner whether the acquired workspace has an active connection to the firm's organization in claude.ai.